Only the access a job needs has to be spelled out when a Claude Managed Agents environment denies traffic by default. Registry access, MCP server access and individual hosts each have their own optional field: `allow_package_managers`, `allow_mcp_servers` and `allowed_hosts`. This TypeScript SDK call sets all three at once, though any of them may be dropped:

```ts
const env = await client.beta.environments.create({
  name: "my_env",
  config: {
    type: "cloud",
    networking: {
      type: "limited",
      allow_package_managers: true,
      allow_mcp_servers: true,
      allowed_hosts: ["api.example.com"],
    },
  },
});
```

The object holding them is the `networking` block with its type set to `limited`.